**I flipped on Offline access for our Claude OAuth app. Existing customers have to be unlinked and relinked to get refresh tokens, I assume?**

No unlink is needed. A refresh token in Linked billing (Claude Platform OAuth, beta) depends on two conditions. The **Offline access** setting must be on for your app, which you've done, and the customer must have approved `billing:attribution offline_access`. Customers whose earlier approval left out `offline_access` get a refresh token by approving again. That new approval replaces their connection, the record tying their Claude organization to one of your user profiles, with no unlink step first. The setting alone isn't enough without the customer's approval.